**Why does `type` always say "error" in Managed Agents failure responses?**

*I'm switching on the top-level `type` field to classify failures, and every response lands in the same branch.*

You're reading the outer field, and the specific kind of error sits one level down, in `error.type`. Claude Managed Agents endpoints (beta) use the standard Anthropic API error format: an HTTP status code plus a JSON body containing `type`, `error` and `request_id`.

```json
{
  "type": "error",
  "error": {
    "type": "invalid_request_error",
    "message": "Description of what went wrong"
  },
  "request_id": "req_011CRv1W3XQ8XpFikNYG7RnE"
}
```

In this body the inner value, `invalid_request_error`, is what classifies the failure, and it pairs with HTTP 400. Other inner values include `not_found_error` with 404 and `rate_limit_error` with 429. The `message` beside it describes what went wrong.